**Get one S3 storage bucket's EFS status from Python?**

*I have the `estrg_` ID. What's the call?*

Use the Admin API through the Anthropic Python SDK. For an Amazon S3 bucket registered as customer-owned storage for Enterprise Frontier Safeguards (beta), pass its storage ID to `retrieve`, then read `status.type` from the returned object:

```python
import anthropic

client = anthropic.Anthropic()

storage = client.beta.organization.external_storage.retrieve(
    "estrg_01SDCCSbTxrXDpWc1phhtcfK"
)

print(f"status: {storage.status.type}")
```

Replace the sample ID with your own. The request uses the same Admin API credentials as setting up customer-owned storage. The printed value gives the bucket's lifecycle stage: `pending_configuration`, `available`, `active`, or `draining`.